A local review in Claude Code that mentions no minor issues and no bugs that predate your change may be filtering them out. On Fable models and Claude Opus 5.5 or later, at any effort below `max`, `/code-review` leaves out those nits and pre-existing bugs unless asked for them. Security problems and `REVIEW.md` violations, as marked by Claude, are exempt and still get reported. Terminal sessions filter this way. Runs through `claude -p` or the Agent SDK do so from Claude Code v2.1.347, while cloud sessions, the desktop app and the VS Code extension do so from v2.1.348.